Overnight, a queue worker at an e-learning company turns uploaded lecture slides into quizzes with the Claude API. Teachers who generate a quiz live almost always get one. Quizzes from the overnight queue, or from the function that reruns timed-out calls, are sometimes blank.

Only the live endpoint was given fallback, the step that sends a declined request to another model. The best practice for classifier refusals is to cover every request path, and retry handlers and background workers each need their own fallback. A refusal arrives as HTTP 200 with `stop_reason` set to `refusal`, so automatic retries and error handlers let it through as a success.

The worker and the rerun function should both check `stop_reason` before saving content, throw away any partial output, and pass the request to a different model, since the same model usually declines the same request again.